**Q: After compaction my reply's prompt is small. Does the summarizing step get billed at that cheaper small-prompt rate as well? Using Claude Haiku 5.5.**

No. With threshold compaction on the Messages API, the summary and the reply are priced separately, each by the size of its own prompt. Claude Haiku 5.5 has long context prices for prompts over 100,000 tokens, so a summary written from a prompt above that line is billed at those prices even when the reply that follows has a short prompt.

Anthropic's October 21, 2026 test shows how this plays out at the default 150,000-token trigger: each 45-request session on Claude Haiku 5.5 produced 3 summaries, and every one had a prompt over 100,000 tokens.